Supervising attorney, director and oversight committee are examples of the roles that oversee work in a government office, legal aid organization or clinic. For a user in one of those settings, Anthropic's Product Counsel plugin does not discard its escalation structure; it renames the roles to match that supervision chain, and it has Claude ask about restrictions on practice. The instruction is in `cold-start-interview`, a skill of the product-legal plugin in the anthropics/claude-for-legal repository.